Seeing the opening words of a reply again in every streamed element is expected behavior with Claude for Foundation Models (Swift package, beta, for iOS, macOS, visionOS and watchOS 27). A later element restates what earlier ones contained and extends it, because each one is a snapshot of the response so far and not a delta of new text. The method that delivers these snapshots is `streamResponse(to:)` on Apple's `LanguageModelSession`:

```swift
let stream = session.streamResponse(to: "Explain how tides work.")
for try await partial in stream {
  print(partial.content) // everything generated up to this point
}
```